An analyst who compares design options has been burned before by handoff files whose layout did not match what the next tool expected. She asks how a batch of CAD variants arrives in a usable form.

When the Claude for Manufacturing `design-space-explore` skill emits its output, it loads a shared contract, `../../shared/contracts/variant-manifest.md`. That file defines the exact manifest shape that the `trade-study-report` skill consumes.

The manifest is the record of the batch. It holds the parameters varied and the parametric check result, which shows whether those parameters drive the geometry. It also holds one row per variant with its ID, parameter values, computed properties, status and document reference. A property the model could not compute is absent, not zero. A failed or skipped variant stays in, because dropping it would make the trade study report a narrower design space than the one explored.